**This marketplace isn't on your organization's approved list. Contact your administrator to get it approved.** and **Your organization has blocked this marketplace. Contact your administrator.** are the two messages a member of a Claude Team or Enterprise organization can see when adding a marketplace from their plugins page. Either one means the organization's marketplace allowlist or blocklist refused the repository. Managers who use **Sync from GitHub** or **Sync from GitLab** in **Organization settings** get a different message, which names the repository and the list that refused it.